**Q: An Owner sent me the connect token for our Claude Enterprise MCP tunnel. How do I get it into Kubernetes?**

Create a dedicated namespace, then store the token in a Secret named `tunnel-connect`. Run this in bash or zsh, and paste the token when prompted:

```bash
kubectl create namespace mcp-tunnel
(
  printf 'Connect token: '; read -rs TOKEN; echo
  [ -n "$TOKEN" ] && printf %s "$TOKEN" |
    kubectl -n mcp-tunnel create secret generic tunnel-connect \
      --from-file=connect-token=/dev/stdin
)
```

The token is read from the prompt and piped to `kubectl`, which saves it under the key `connect-token`. Success prints `secret/tunnel-connect created`. The Secret's name matches `tunnel.connectTokenSecret` in the Helm `values.yaml`. If your install has another name, use it in place of `mcp-tunnel` as the namespace.